**Errata for an Internal Wiki Entry on Claude Context Editing**

Our wiki entry on context editing, the Claude Platform feature that selectively clears content from a growing conversation history, contained four mistakes. Each is quoted and corrected here.

*"Context editing has its own endpoint."* Incorrect. It is part of the Messages API. A request to `/v1/messages` uses it through the `context_management` field. The request must also carry the beta header `context-management-2025-06-27`, because the feature is in beta.

*"It is generally available on the newest models and in beta on older ones."* Incorrect. The status does not vary: context editing is in beta on every model and on every platform that supports it.

*"Only the Claude API and Amazon Bedrock offer it."* The list was too short. Seven platforms provide context editing through the Messages API, each in beta and each for all models:

1. Claude API
2. Amazon Bedrock
3. Amazon Bedrock (bedrock-runtime)
4. Claude Platform on AWS
5. Claude Models on Google Cloud (Anthropic managed)
6. Claude Models on Google Cloud (Google managed)
7. Microsoft Foundry

*"It is eligible for both zero data retention and HIPAA."* Only the first half holds, and it has a condition. Requests to `/v1/messages` with `context_management` are eligible for zero data retention, with restrictions that apply to Covered Models. They are not eligible for HIPAA. The two statuses are separate, so the corrected entry gives each its own line.